**Troubleshooting: `claude plugin eval` exits 1 in CI on an untrusted directory**

*Symptom.* A Claude Code plugin eval (v2.1.269 or later) works on your laptop, but the same command exits with status 1 in a CI job.

```bash
claude plugin eval ./my-plugin --json
```

*Cause to check.* Before loading anything from a directory you haven't trusted, Claude Code asks `Trust this plugin directory?`. It can't ask when stdin or stdout isn't a terminal, or when the command runs under `--json`. With no way to get an answer, the command exits 1. The `--json` condition applies on its own, so the command above also exits 1 in a normal terminal if the directory is untrusted.

*Fix.* Use one of the three conditions under which the prompt is skipped:

1. The directory is already trusted, either from this prompt or from an interactive `claude` session.
2. The target is the name of an installed plugin or of a skills-directory plugin.
3. The command includes `--trust-plugin`.

```bash
claude plugin eval ./my-plugin --json --trust-plugin
```

*Before you add the flag.* `--trust-plugin` is only for a plugin you would run on your own machine. The eval command loads the plugin's skills, hooks and agents and runs its suite as you, which makes it the same trust decision as `claude --plugin-dir`. A plugin you don't trust should not be evaluated.

*Side effect of answering the prompt.* Saying yes inside a git repository trusts the entire repository, not just the plugin's folder, and the trust extends to interactive sessions.